Tessera AI lets a customer bring its own playbook to an enterprise transformation. In practice, according to the company's Claude Marketplace listing, the customer's templates and best practices guide every agent on the platform. Those agents run in an instance isolated to that company. Tessera AI is a Claude-powered product that plans and executes migration work across a company's systems.